An operations engineer often worked on remote machines through an old, plain terminal program. Claude Code's colors looked wrong there, and some text was hard to pick out against the background. He had resorted to copying output into an editor in order to read it comfortably.

Claude Code 0.2.30, released on April 2, 2025, added an ANSI color theme, and its stated purpose was better terminal compatibility. ANSI colors are the standard set of colors that terminal programs use. For a person whose terminal did not show Claude Code's colors well, this theme was the option aimed at the problem. On each remote machine he could run `claude --version` to check whether the installed Claude Code was 0.2.30 or later, the point at which the theme was added.